A senior data engineer has been planning a redesign of his company's pipelines for months, but every time he starts, another incident pulls him away. A colleague suggests letting an AI model take some of the incident work, and he asks what the point would be beyond closing tickets.

Anthropic's on-demand webinar "Claude Code for Data Engineering" gives its reason. Anthropic's data engineering team hands much of its reactive work, such as chasing broken pipelines, stale data and changed KPI values, to Claude. According to the webinar, this frees engineers "for the higher-level architecture that prevents these issues in the first place." In the engineer's case, the hours now lost to incidents are the hours that the redesign needs, and architecture is the work that the webinar says stops such incidents from arising.